N26's customer-facing virtual assistant gives customers instant support in five languages and operates around the clock. Behind that service, according to Anthropic's customer story about the digital bank, Claude analyzes thousands of conversations every day. It summarizes the interactions and identifies trends, and N26 uses this work to help improve the quality of its service.